Three months into a yearly subscription, the head of a US engineering consultancy decides that five of his ten people should move to a higher seat type. Omar, his office administrator, has to predict the charge and first guessed a full twelve months of the higher cost.

On an annual Claude Team plan, seat upgrades are charged immediately and prorated to the time left. Anthropic's annual billing example shows the arithmetic. The subscription began January 1 with 10 Standard seats, and five are upgraded to Premium seats on April 1, with 275 days remaining in the subscription year:

($80 × 5 seats × 12 months) × (275 ÷ 365) = $3,616.44

The payment method is charged $3,616.44 on April 1, covering the upgrades for the remainder of the subscription year. Omar can use the same formula with his own dates and current prices. The example uses US prices, excludes taxes, and pricing is subject to change.